A customer success manager has been working with Claude in one long thread about a client's renewal since Monday. On Wednesday the admin announces that Claude can now look up billing. Colleagues who start fresh conversations get subscription answers, but in her thread Claude does not seem to use the new access.

This comes from how the Stripe connector in Claude Tag reaches threads. New threads pick up the connector on their own. In an existing thread, you need to ask Claude to use the service by name.

She has two options, provided that the connector is on in her channel. She can start a new thread, or she can stay in the old one and mention Stripe explicitly:

```text
@Claude use Stripe to check this client's subscription.
```

Naming Stripe lets her continue the renewal discussion in the same thread.